A yoga studio manager has already recorded how she likes reports delivered, and she does not want her tax materials to turn up in some other form. The tax-prep skill in Anthropic's small-business plugin honors that stored choice. Before delivering the accountant packet, meaning the tax materials prepared for a CPA's review, Claude checks the `Output preference` entry in the owner's `## Business context` block. This is a shared style guide rule, kept in `../../shared/artifact-style.md`. The skill states it firmly: "Deliver the accountant packet per the owner's stored output preference — never default to a markdown file." The possible preferences are the visual artifact, which is the default, then docx, md, notion, canva and "Best for skill". The manager gets a markdown file only if md is what she chose.